# Leaving Beta Is Not One Thing: Five Claude Platform Cases from August 2026

A beta header is a value that a request sends to opt into a feature that is still in beta. When a feature leaves beta, requests that keep the old header do not all behave alike. Five changes in August 2026 show the range.

| Feature | Left beta | Old header or version | Effect of keeping the old form |
|---|---|---|---|
| Agent Skills and the Skills API (`/v1/skills`), Claude API | August 19 | `skills-2025-10-02` | Requests continued to work unchanged |
| Admin API user management for Claude Enterprise (claude.ai) organizations | August 19 | `ce-user-management-2026-07-13` | Requests were accepted unchanged |
| Files API (`/v1/files`), Claude API | August 19 | `files-api-2025-04-14` | `/v1/files` requests worked and returned the previous response format |
| Computer use tool, Claude API | August 19 | Beta versions such as `computer_20251124` | Earlier versions remained available |

For Skills, the header also stopped being required on Messages API requests that load Skills through the `container` parameter. The Enterprise endpoints cover members, invites, groups, and custom roles, and the header stopped being required on group and custom-role requests.

With the Files API, the header selected the response format, so removing it changed what `/v1/files` returned. Messages API requests that reference an uploaded file stopped needing it as well.

Computer use left beta under a new identifier, the `computer_toolset_20260801` toolset, which takes no beta header. Upgrading an existing integration to it changes the request shape and tool handling.

The fifth case was partial. On August 26, 2026, the Compliance API session endpoints, which retrieve session transcripts, left beta for Cowork and Claude Code sessions, while the session types added that day (Claude Science and Claude for Microsoft 365) arrived in beta.